**`formal` and `conversational` are format examples**

`formal` and `conversational` are the two task types written into `ORCHESTRATOR_PROMPT`, the planning template of the Claude Cookbook's Python orchestrator-workers recipe. They illustrate the XML layout and do not fix the subtasks.

```xml
<task>
<type>formal</type>
<description>Write a precise, technical version that emphasizes specifications</description>
</task>
```

In the recipe's water-bottle run, with the code's model set to `claude-sonnet-5-5`, the orchestrator picked three approaches of its own: `technical-specifications`, `lifestyle-emotional` and `benefit-practical`.